Writing a thin HTTP wrapper for his team, Kwame wants typed fields for every header that the call for customer verification links can take, and he needs to know which ones to mark as optional.

That call is the Claude API's beta Create Action URL endpoint (`POST /v1/user_profiles/{user_profile_id}/action_urls`), which creates a link sending a user profile's end customer to the Verification Portal. It lists three headers, and all three are optional:

- `anthropic-version` takes a string. The example request sends `2026-10-21`.
- `anthropic-beta` takes an array of `AnthropicBeta` values.
- `anthropic-workspace-id` takes a string.

Kwame's wrapper can model two optional strings and one optional array. The example request to `api.anthropic.com` also sends `Content-Type: application/json` and `Authorization: Bearer $ANTHROPIC_API_KEY`, so he includes those two headers as well.